**Handover note: duties of a hand-written Go worker**

You are taking over our own Go worker for self-hosted Claude Managed Agents (beta). It claims work items, each tied to a session, and mounts memory stores for them. Four behaviors matter most when you change it.

*Keep the `Anthropic-Worker-ID` header on every poll.* Our liveness alert uses `WorkersPolling` from the work queue statistics, and that number ignores any worker that polls without the header. Dropping it makes the count read 0.

*Always forward the work item's `Secret`.* This per-session value (`secret` outside Go and C#) has to reach the worker. Without it the work item fails, Go reports `ErrSessionMemoryNoToken`, and the log says `the work item carried no sessions token`. Our code failing to pass it along is one possible cause. The other is that memory stores on self-hosted sandboxes are not enabled for the organization. If a worker that polls and runs sessions in a single process still logs this, contact support.

*Watch the worker log, because the session sees little.* A failed mount is logged and fails the work item. A failed sync is logged and never reported to the session. Of the memory store failures, only a refused write to a read-only store reaches the agent, which receives it as a tool error.

*Restart stuck sessions in the right order.* After a mount failure, repair the cause on the host first. Then send the session a `user.interrupt` event, which puts its work back in the queue. Whichever worker claims it next attempts the mount again.